The `traces` object in a Claude API telemetry destination response holds the settings for traces that the OpenTelemetry destination receives. It has four fields. `content_mode` says what exported spans contain, for example `"metadata_only"`. `enabled` says whether the destination receives traces. `endpoint_url` is the full URL traces are posted to, or `null` when `/v1/traces` is appended to the base URL. `max_content_bytes` caps the content per span, or is `null` when only the API's maximum applies.

```json
"traces": {
  "content_mode": "metadata_only",
  "enabled": true,
  "endpoint_url": "endpoint_url",
  "max_content_bytes": 0
}
```